**Designing a pipeline: reader, database, SIEM. At which stage should Claude Compliance API Security posture activities get normalized to an open schema?**

Between the reader and the database. Anthropic defines a mapping from Security posture activities in the Compliance API to the Open Cybersecurity Schema Framework (OCSF), an open schema for security events. Your own pipeline runs that mapping: it reads the activities, converts each one to its OCSF class and attributes, and only then stores the result. The order is therefore read, map, store. The mapping targets OCSF 1.6.0. Loading the events into your security information and event management (SIEM) system is a separate task from the mapping itself.